A website's host name is kept by Anthropic in its own record, without account ID, organization ID, or IP address, when the site is checked and appears on Anthropic's site safety list. The request for the check is logged apart from that record, with the request timestamp, OS/Chrome version, IP address, and account ID of the user. In an Enterprise Admin Console deployment of Claude Desktop, both records come from the site safety check that Claude in Chrome and the built-in browser request.